The quick draft in Anthropic's k12-lesson-differentiation skill is built on Steps 2–3, never instead of them. Before sketching anything, Claude is told to run Step 2 in full, making every Learning Commons Knowledge Graph call exactly as written, and then Step 3, the eight differentiation rules. A draft sketched without the Step 2 grounding counts as a critical failure. The draft is chat text only; the documents are made at Step 5, in the turn the teacher gives the go-ahead.